**Q: I use three machines with three operating systems, and on one of them I can't find the Claude for Desktop MCP config at all. Is my install broken? Where should it be?**

A missing file just means you need to create it. Claude for Desktop is configured for Model Context Protocol (MCP) servers in `claude_desktop_config.json`, and the location depends on the platform:

- macOS: `~/Library/Application Support/Claude/claude_desktop_config.json`
- Linux: `~/.config/Claude/claude_desktop_config.json`
- Windows (PowerShell notation): `$env:AppData\Claude\claude_desktop_config.json`

Open it in any text editor. With VS Code installed, the macOS command escapes the space in the path:

```bash
code ~/Library/Application\ Support/Claude/claude_desktop_config.json
```

On Linux, run `code ~/.config/Claude/claude_desktop_config.json`, and in Windows PowerShell, run `code $env:AppData\Claude\claude_desktop_config.json`.